Statutes to look at, areas of case law to explore and search terms to try in Westlaw make up the research roadmap that Anthropic's law clinic plugin gives a student beginning work on a legal issue. None of these items counts as an authoritative citation; they are leads, and the student must verify all of them. In Claude for Law School Clinics, the roadmap comes from `/research-start [issue]`.